**Q: Nightly job: many unrelated Claude conversations, all starting with one long system prompt. Automatic caching is on and savings are disappointing. Why?**

Automatic prompt caching on the Claude API amortizes only within one conversation, so your independent jobs gain little from it, and in some cases automatic caching alone is a pure surcharge. Add an explicit breakpoint, a `cache_control` marker, on the static system prefix that the conversations share.

Explicit breakpoints are the better choice in two situations: many independent conversations sharing a static prefix, which is yours, and prefix layers that change at different rates. In Anthropic's cookbook worked example, one explicit breakpoint on the static system prefix roughly halved cost per task across a queue of independent tasks. Your figure will depend on the workload.